**We built our own model gateway. Can Claude Managed Agents send its model calls through it, and where do they go if I configure nothing?**

Yes, with self-hosted Claude Managed Agents, the option where you host both the service and the sandboxes. Choose it when model calls must go to your own model gateway, Amazon Bedrock, Claude Models on Google Cloud (Google managed), or Microsoft Foundry. With cloud sandboxes or self-hosted sandboxes, the model runs at Anthropic.

Your applications, workers, server, and database sit inside your network. The server is the component that sends each model call out to the inference provider, the destination you configure for model calls. Unless you configure a different one, that provider is the Claude API.